**Salesflare and Its Claude Connector**

A CRM (customer relationship management system) is the software in which a sales team records its customers, deals and interactions. Salesflare is one such product. Its listing in the Claude marketplace describes it as "a simple yet powerful CRM for small and medium-sized B2B businesses", that is, companies that sell to other businesses. The same listing says Salesflare helps teams track leads automatically, follow up consistently, manage visual sales pipelines, collaborate on customer relationships and reduce manual CRM admin.

The Salesflare plugin in the Claude marketplace links Claude to a user's own Salesflare CRM. Its purpose is to let the user find, summarize and update sales data without switching tools. The listing's tagline is "Manage and explore your CRM in Claude".

Some of the connector's uses concern records directly. A user can look up accounts, contacts, opportunities, tasks, notes, meetings and customer interactions held in Salesflare, and can create new CRM records or update existing ones.

Other uses draw conclusions from those records. The connector can be used to summarize relationship history, to identify deals that need follow-up, and to prepare better outreach based on real CRM context. According to the listing, bringing that context into Claude lets sales teams work faster while staying grounded in their actual Salesflare data.